**Q: Back when I started with LLM APIs, shrinking the output cap was the standard speed trick. Does that still hold for `max_tokens` on the Claude API?**

Treat `max_tokens` as a backstop, not as a tuning knob. With thinking on, the cap covers thinking and tool calls as well as text, so a low value can be used up before any answer is written, and the request ends with nothing for your user. The API enforces the cap on each response and the model can't see it, so it can't pace itself to fit. Even where latency advice suggests `max_tokens` as an output limit, use it only as that backstop: set it above what healthy responses need, and first count how many recorded tasks it would have ended.